**Setup for Anthropic's async tool loop tutorial**

*New here. I want to try the tutorial where you build a Messages API loop that runs a slow tool in the background for Claude. What should I have installed first? I might do it in C#.*

Every language version of the async tool loop program needs two things: the latest version of the SDK, and a credential that the SDK is able to find. If you're working on your own computer, signing in with the CLI gets you that credential. Other kinds of credentials are covered in the Claude Platform authentication documentation.

Since you mention C#, there is one more requirement for that version of the program: .NET 9 or later. Plan for about 15 minutes to complete the tutorial.